Before each release of his MCP (Model Context Protocol) server, Omar edits the version number in `server.json` by hand and then pushes a matching git tag. Last month he tagged v2.1.0 while the file still said 2.0.3.

The example GitHub Actions workflow for the MCP Registry (currently in preview) includes an optional step, commented out by default, that sets the version in `server.json` from the pushed tag. It belongs before `./mcp-publisher publish`:

```yaml
- name: Set version in server.json
  run: |
    VERSION=${GITHUB_REF#refs/tags/v}
    jq --arg v "$VERSION" '.version = $v' server.json > server.tmp && mv server.tmp server.json

- name: Publish server to MCP Registry
  run: ./mcp-publisher publish
```

The first line strips the `refs/tags/v` prefix from `GITHUB_REF`, so the tag `v2.1.0` yields `2.1.0`. Then `jq` writes that value into `.version`, and the temporary file replaces `server.json`.